The `/v2` suffix is part of the Claude API Go SDK's module path, which in full is `github.com/anthropics/anthropic-sdk-go/v2`. That path is the argument to `go get` and also the import path, under which the package is named `anthropic`. Client options live one level down, in the `option` package at the same path plus `/option`.

```bash
go get github.com/anthropics/anthropic-sdk-go/v2
```

```go
import (
    "github.com/anthropics/anthropic-sdk-go/v2"
    "github.com/anthropics/anthropic-sdk-go/v2/option"
)
```